# Worked example: a rejected API key blocks `claude --teleport`

Priya wants to pull a Claude Code cloud session into her terminal. Her shell has the `ANTHROPIC_API_KEY` environment variable set, and she runs Claude Code v2.1.296:

```bash
claude --teleport
```

Claude Code prints:

```text
Cloud sessions aren't available: api.anthropic.com didn't accept this session's credentials when Claude Code asked for your organization's policy. Cloud sessions use your claude.ai login. ANTHROPIC_API_KEY is set, so this session is using API-key auth — unset it (or run in a shell without it) to use cloud sessions.
```

**Reading the opening.** `Cloud sessions aren't available:` means the request for the organization's cloud-session policy failed. From the shell, with flags such as `--cloud` or `--teleport`, the cause follows the colon. It might be a proxy refusing the request with HTTP 403, a server error, or, as here, credentials the API didn't accept.

**Reading the middle.** `Cloud sessions use your claude.ai login.` says that cloud sessions run on Priya's claude.ai login. They do not run on the key her local session uses in its place.

**Acting on it.** The message names the rejected credential, so she removes it and repeats the command:

```bash
unset ANTHROPIC_API_KEY
claude --teleport
```

A shell that never had the variable set would serve equally well.

**A similar-looking message.** The same sentence can end a policy denial, one that opens with `Cloud sessions are disabled by your organization's policy.` and names the credential. In that case Claude Code did check a policy: that of the organization that issued the key, which can differ from the organization behind the claude.ai login.